The status group 502, 503, 504 and 529 marks transient errors in the Compliance API. The standard handling is a retry with exponential backoff, meaning that the wait grows between attempts. The `x-should-retry` response header overrides this: when it is `false`, do not retry. Three cases are exceptions to the general rule: local sessions temporarily unavailable, a delete not run, and Security posture errors.